Claude Academy's AI-native SDLC playbook merges requirements and design into a single prompted Claude session. Claude reads intent.md, the approved statement of what was asked for, and produces one requirements and design spec from it, constrained by the organization's skills and with concerns flagged. This replaces the traditional arrangement of two phases run by two teams, in which analysts formalize the idea into requirements and designers then parse those requirements back into a design. The playbook acknowledges that the split exists for accountability but describes it as slow and lossy.